After a routine dependency upgrade, site reliability engineer Tomoko sees new spans in her tracing dashboard around every call to Claude, although nobody wrote instrumentation for them.

They come from the Anthropic Java SDK. Version 2.72.0 (2026-10-14) added native support for OpenTelemetry tracing. If an app registers a global tracer provider, the SDK creates spans with it after the upgrade, and those spans are exported with the rest of the app's traces. Requests also get trace context headers from the global propagator.

Tomoko can keep the spans or switch tracing off in one of two ways. The first is a call on the client builder:

```java
.openTelemetry(false)
```

The second is an environment variable, which applies to a client built with `fromEnv()`:

```
ANTHROPIC_OPEN_TELEMETRY=false
```